Updating runners comes first, and checking that they send traffic through the proxy comes last. Between those two, you build the proxy on its own VM, then point the runners at it and replace them so that the runner egress rule, the limit on their outbound access, applies. All of the environment's runners must be updated before its first Agent Proxy key is issued. This is the setup sequence for the self-hosted Agent Proxy in Claude Code, a public beta feature for self-hosted environments.